The operations person at a small promotion agency keeps track of the services his team signs up for. When a colleague asks to add a music data plugin to Claude, he wants to know whether it has any tools for starting, checking or ending a plan. Viberate music data, the plugin in question, lists four subscription tools on its Claude marketplace page:

- `buy_subscription`
- `cancel_subscription`
- `get_subscription_status`
- `manage_subscription`

The names cover buying, cancelling, checking the status of and managing a subscription. They appear in the same tool list as the plugin's music tools for artists, tracks and festivals, such as `search_artists`, `get_track_metrics` and `get_festival_lineup`.